**From `output_format` to `output_config` in TypeScript**

Older TypeScript code that carries the message format in `output_format` reflects the arrangement that Anthropic's SDK moved away from on 2026-01-29. On that date, release 0.72.0 of `anthropic-sdk-typescript` switched to sending the format in `output_config`. The feature involved is Structured Outputs, which 0.72.0 also brought to the Messages API, after release 0.69.0 (2025-11-14) had introduced support for it in beta form.